A car dealership's service-desk chat opens every conversation with identical instructions, and each customer's messages then pile up. The developer wants the instructions stored at a fixed point and the conversation handled without bookkeeping.

Claude's prompt caching on the Messages API can do both in one request. A top-level `cache_control` field turns on automatic caching, which follows the conversation. An explicit breakpoint pins the system prompt: `system` is passed as an array whose text block carries its own marker.

```json
{
  "model": "claude-opus-5-6",
  "max_tokens": 1024,
  "cache_control": { "type": "ephemeral" },
  "system": [
    {
      "type": "text",
      "text": "You are a helpful assistant.",
      "cache_control": { "type": "ephemeral" }
    }
  ],
  "messages": [{ "role": "user", "content": "When is my next oil change due?" }]
}
```

The automatic breakpoint occupies one of the 4 available breakpoint slots. On Amazon Bedrock (`bedrock-runtime`), the top-level field returns a 400 error, so only explicit breakpoints work there.